Two leads at a publishing house disagree about their old subscription system. One wants to move it piece by piece into another language; the other wants to redesign it. Their manager asks what each route would actually hand them.

In the code-modernization plugin for Claude Code, these are two commands:

```
modernize-transform <name> [module] [target-stack]
modernize-reimagine <name> [target-vision]
```

Transform, the move to a new technology one module at a time, delivers a plan the team approves, tests that pin the old behavior, an idiomatic rewrite, and proof: old and new code run on the same inputs and a script compares them. The old system keeps running meanwhile.

Reimagine, the rebuild on a new architecture, delivers a spec mined from the code, an architecture that is reviewed and approved, and then services scaffolded with executable acceptance tests.